**Decision record: adding a memory store to the support agent**

*Context.* Our support agent runs on Claude Managed Agents in a self-hosted environment. On the host, the `ant` CLI command `ant beta:worker poll --on-work <script>` calls our launch script for each work item, and the script starts one fresh container per session. Each container's entrypoint is `ant beta:worker run --workdir <dir>`. We want sessions to attach a memory store, whose contents Anthropic stores and copies into the sandbox for the session, with changes syncing back.

*Option A: attach the store and change nothing.* Rejected. The CLI worker does not mount memory stores. Sessions would still run, which makes the gap easy to miss, but the agent would find nothing under `/mnt/memory/<store-name>/` and no changes would sync back.

*Option B: keep the poller, replace the entrypoint.* Accepted. The host continues to run `ant beta:worker poll --on-work`. Inside the container, the Python SDK's `EnvironmentWorker.handle_item()` takes over from `ant beta:worker run`. That method services one work item that is already claimed, and it does no polling.

*Consequences.*

- The sandbox needs a POSIX host, meaning Linux or macOS, with a writable `/mnt/memory`. Windows is excluded because the worker opens memory files with `O_NOFOLLOW`.
- We do not list memory directories by hand. `EnvironmentWorker` adds them to the file tools' `allowed_roots` / `read_only_roots` lists itself.
- A directory under `read_only_roots` is refused by the `write` and `edit` tools only. It does not stop `bash`, so we will not describe it as full write protection.
- Containers for sessions without memory stores may keep the CLI entrypoint.